A supervisory reviewer signs off research before publication and wants a quick checklist for the legal statements at the back of a report on a newly covered stock. The equity research initiation report template in the initiating-coverage skill, part of the equity-research plugin in Anthropic's anthropics/financial-services repository, lists five items under "Required Disclosures": analyst certification, important disclosures, company-specific disclosures, legal entity disclosures and other regulatory disclosures. They sit with the appendices on pages 35 and beyond.

The template names these five categories without supplying their text, so the wording has to come from elsewhere. The repository's README adds that users are responsible for verifying outputs and for compliance with the laws and regulations that apply to their firm. The reviewer can tick off the five headings and then read what the draft says under each.